After installing the partner-built Zoom plugin from Anthropic's knowledge-work-plugins repository, an engineering intern sees slash workflows such as `/start` and `/debug-zoom` in its README. He is building a desktop app and wonders why the Electron guidance isn't something he calls directly, and which phrases it is tied to.

The header of the `zoom-meeting-sdk-electron` skill answers both questions. It marks the skill as not user-invocable and lists six triggers:

```yaml
user-invocable: false
triggers:
  - electron meeting sdk
  - zoom meeting sdk electron
  - embed zoom in electron
  - electron zoom bot
  - zoom node addon
  - zoom raw data electron
```

Between them, the triggers name embedding Zoom in Electron, an Electron Zoom bot, the Node addon and raw data. The intern's task, putting Zoom meetings inside an Electron desktop app, matches "embed zoom in electron" most closely.